Betas with names that begin with `user-profiles-` should be left off a Claude API request that checks an end customer's zero data retention (ZDR) approval. Some of these betas drop the approval status from the user profile in the response. A vendor reading the status for one of its customers should therefore retrieve that customer's user profile by ID without sending any beta that carries this prefix.